An import company automates its staff changes. A new buyer needs phone service on her first day, a different arrangement if her role changes, and removal when she leaves. Developer Olu maps these three moments to Zoom Phone calls.

Each moment matches a calling plan operation in the Zoom Phone API, as inventoried by the Zoom plugin for Claude:

```
POST   /phone/users/{userId}/calling_plans              assignCallingPlan
PUT    /phone/users/{userId}/calling_plans              updateCallingPlan
DELETE /phone/users/{userId}/calling_plans/{planType}   unassignCallingPlan
```

On the first day, `POST` assigns a calling plan to the user. A role change calls for `PUT` on the same path, which updates the user's calling plan. At departure, `DELETE` unassigns it, and this call uses a longer path that ends in `{planType}`. Olu's removal step therefore needs the plan type as well as the user's ID.